# Test plan: the busy-server 429 on local session transcripts

These cases verify a client of the Claude Platform Compliance API that reads local sessions (sessions run on users' machines) through `GET /v1/compliance/apps/sessions/local/{session_id}/messages`. For a page of a very large session, this endpoint, and no other, can answer with a special 429. Mock it with this body:

```json
{
  "error": {
    "type": "rate_limit_error",
    "message": "Too many large session transcripts are being read at once. This is not a limit on your organization. Retry this request after the number of seconds in the retry-after header.",
    "details": { "error_code": "transcript_read_server_busy" }
  }
}
```

| Case | Mock setup | Expected behavior |
| --- | --- | --- |
| Detection | Same body, message reworded | Still recognized, because the client matches `error.details.error_code` |
| Classification | Body above | Not logged as a quota overrun; no request budget is involved |
| Mid-transcript | Request has a `page` value | Waits the `retry-after` seconds, resends with the same `page` |
| First page | Request has no `page` | Resends with no `page` |
| Ordering | Each `order` value in turn | Handled alike, since either can trigger it |
| Repeat | Error returned three times | Waits and resends unchanged each time |
| Missing header | No `retry-after` | Waits 1, 2, 4 seconds and so on, never above 60 |
| Chronic | Error recurs over several runs | Surfaces the `request-id` header for a report to the Anthropic representative |

Add one contrast case: a 429 of type `rate_limit_error` without that code. Local session endpoints count against the shared limit alone (600 requests per minute per parent organization), so the client should attribute this response to that limit. Status and type are identical in both situations, which is why the detection case matters most.